# Code review: a Python script that registers organization webhook endpoints

The script under review uses the Anthropic Python SDK to register endpoints for organization webhooks, a beta Claude API feature that sends events about an organization to a URL. It reads an Admin API key from `ANTHROPIC_API_KEY`.

```python
client = anthropic.Anthropic()

for event in ["external_key.failed", "external_key.recovered"]:
    client.beta.organization.webhooks.create(
        url="https://example.com/anthropic-webhooks",
        name="Key events",
        enabled_events=[event],
    )
```

**Blocking: the URL is reused.** The loop tries to give two endpoints one URL. A request that would leave two enabled organization webhook endpoints sharing a URL is rejected with a `409`. Creating one endpoint per event also uses up the allowance of 32 endpoints per organization, beyond which requests return a `400`. Combine the events:

```python
endpoint = client.beta.organization.webhooks.create(
    url="https://example.com/anthropic-webhooks",
    name="Key events",
    enabled_events=["external_key.failed", "external_key.recovered"],
)
print(endpoint.id)
```

**Retry logic must tell two conflicts apart.** A `409` also occurs when some other request modified the organization's endpoints simultaneously. That case is resolved by retrying. The shared-URL case needs a change to the request or to the other endpoint.

**Log the text of every `400`.** If `enabled_events` later comes from configuration, it could be empty or hold a typo. A create request with no event types is refused with a message explaining the problem, as is a `url` that breaks the endpoint field rules. An event type that organization webhook endpoints don't accept produces a message listing the types they do accept. A `400` is also returned when the organization has no default workspace, which no edit to this script would fix.

**Keep the secret.** The create response includes `signing_secret`, which the receiver needs to verify signatures.